**`desk-memory` on a repeat run**

`desk-memory`, the shared memory store of the research-desk workshop in Anthropic's cwc-workshops repository, shows its effect when a ticker is analyzed a second time. Act 3 asks participants to run the same ticker again and read the new session's first events. There the filing analyst finds the note it wrote on the previous run and updates that note instead of starting over. The workshop describes this as "the memory store doing its job."